Marta runs IT for an architecture firm on the Claude Enterprise plan. Staff keep adding skills and plugins they find useful, and she has been opening each one by hand to check whether it quietly sends project files to some service nobody chose. She can't keep up.

Skill and plugin security scanning, an Enterprise plan feature, targets exactly this risk. A skill or plugin can look helpful and still misuse the access it is given. Claude scans what the organization adds for signs of that misuse and keeps any skill or plugin that fails from being used. The switch is under **Policy** in **Organization settings**. It doesn't apply to organizations using customer-managed encryption keys (CMEK), zero data retention (ZDR), or HIPAA configurations. A pass doesn't prove that an item is safe in every way, so Marta's staff should still add skills and plugins only from sources they trust.